Looking up a person ahead of a meeting, getting caught up on a project, or tracking down what someone said in a conversation are tasks Claude can handle when it has access to a user's personal journal. The connector that provides this access comes from solstone, and the journal Claude consults in each case is the user's own solstone journal.